**Q: I'm writing the email that tells our staff what to do now that the Claude for Government web app is retired. What are the actual steps for a regular user?**

There are three, and the last is optional:

1. Install Claude Desktop, or receive it.
2. Choose **Sign in with your organization**.
3. If they want their old conversations and projects, run the Claude for Government Web import.

Each person runs the import for their own data, once their Claude Desktop is up to date. One detail is worth confirming with IT before you send the email: until a device has the managed settings that connect Claude Desktop to Claude for Government, the app shows the regular claude.ai sign-in.